Agents in a swarm can have one agent coordinating the others, can coordinate as peers, or can work independently with minimal coordination. Those three arrangements are labeled Team Leader, Collaborative and Autonomous, in that order. A user chooses among them by answering "How should agents coordinate?" during interactive setup in Claude Code. That is the "Coordination" question of the multi-agent-swarm plugin's launch command, which is reproduced in the command-development skill of Anthropic's plugin-dev plugin.